`spybrands-add-on-miss.md`, `connecting-claude-ai-via-mcp.md` and `deploy-meta.md` are reference documents for special cases in the QuickDesign CLI skill's `references/` folder. The first applies when `spy brands --search`, a query of the Spy Brands competitor ad library, returns 0 results; Claude confirms, resolves the brand's Facebook page and runs `spy add`. The second explains how claude.ai web users connect via MCP and which features are CLI-only. The third documents the `meta` commands, which publish designs as PAUSED Meta ads and offer insights, report and radar analytics.